Contentsquare is a plugin in the Claude marketplace on claude.com, where its listing offers an "Add to Claude" option. The listing describes Contentsquare as an "experience analytics platform for digital businesses." Once the plugin is added, a person can put questions about their analytics to Claude in natural language, and the listing names 21 tools that the plugin makes available.